An organization that wants Claude to carry out tasks on websites does not have to settle on a single browser. It can let Claude work inside the desktop app's own browser, let Claude work through an extension in Chrome, or allow the two together. These options are called the built-in browser and Claude in Chrome, and the browser controls for enabling them are available on Team and Enterprise plans.